`/triage-nda` is a skill in Claude's Legal plugin that rapidly triages an incoming non-disclosure agreement. It assigns one of three classifications: GREEN means likely standard, YELLOW means counsel review, and RED means full legal review. Once the Legal plugin has been added, the skill can be used in any Claude chat by typing `/` and the skill's name.